An IP team needs to know which registrations are coming up for renewal, which maintenance fees are owed and which use declarations must be filed. It also needs a way to enter new assets, change existing ones, log a maintenance filing and look through its register for gaps, lapses and use-in-commerce questions. In Anthropic's claude-for-legal repository on GitHub, these jobs go to the portfolio skill of the ip-legal (IP Counsel) plugin, which also receives handoffs from prosecution and clearance work.